Mei-Ling works in platform engineering and wants to understand the mechanics of a tool before she adopts it. A colleague told her that Claude Code can operate their Railway projects, and she asks what actually gets run when someone types a request.

The Railway plugin for Claude Code follows what its marketplace listing calls a CLI-first approach, CLI meaning command-line interface. Its first choice is the `railway` CLI, used with JSON output. The stated reason for that pairing is reliable automation. For advanced operations, the plugin falls back to Railway's GraphQL API. So Mei-Ling can expect two routes in a fixed order of preference: the `railway` command-line tool as the default, and the GraphQL API as the fallback when the operation is an advanced one.